`ANTHROPIC_MODEL` sets the model name Claude Code requests for the main session, and `ANTHROPIC_DEFAULT_HAIKU_MODEL` sets the name it requests for background traffic. Include them in an LLM gateway rollout when the gateway routes model names that don't match Claude Code's defaults, or when background functionality should go to a different model. The overrides don't cover every call. Some background sub-calls request a built-in model ID regardless, so the gateway should route both the override names and the built-in IDs that Claude Code requests when no override is set.